Code that parses the reply to a workspace archive request on the Claude API finds, in the example reply, identifiers (`id`, `compartment_id`, `external_key_id`, `user_profile_id`), timestamps (`created_at`, `archived_at`), simple string values (`name`, `display_color`, `type`) and nested objects (`tags`, `data_residency`, `inference_data_privacy`). Together these fields make up the example `BetaWorkspace` object from the beta Archive Workspace endpoint, `POST /v1/organizations/workspaces/{workspace_id}/archive`.